A game studio's bug-triage bot labels its remote tool provider `localhost:8080`, a leftover from early testing. On Claude Sonnet 5.6, its requests come back with a 400 error even though the provider's `https://` address is correct.

The label is the problem. With the MCP connector, the beta Messages API feature for remote Model Context Protocol servers, the API checks server names on Claude Opus 5.6 and Claude Sonnet 5.6. It rejects a name that is empty, that is too long, or that includes an unsupported character, and the colon in `localhost:8080` is one such character. The response carries the error code `mcp_server_name_invalid`, and the error message states the limits.

The check also covers names inside `mcp_tool_use` blocks, which record Claude's MCP tool calls, when the application sends them back. The migration guides for those two models explain how to rename a server in a running conversation.